**Questions from a Claude Code CLI user trying the Claude Desktop Code tab**

*I use `claude mcp add` and `/plugin`. What replaces them?*
In Desktop, MCP servers (connections to external tools) come in through the Connectors UI, which serves local and SSH sessions, or through the configuration files shared with the CLI. Plugins are handled in the Plugin manager UI. The CLI's other route for servers is a `.mcp.json` file.

*Where is `dontAsk`?*
The CLI has all permission modes. Desktop has Manual, Accept edits, Plan, and Auto, and gives you `dontAsk` only when you set it as the default.

*How do I get Bypass permissions mode?*
That depends on your plan. On Pro, Max, and Ultra, enable it with the toggle in Settings. On Team and Enterprise it can also appear, and an organization keeps it off by setting `permissions.disableBypassPermissionsMode` to `"disable"` in managed settings.

*What can I attach?*
Desktop takes PDFs as well as images. In the CLI, attachments are images that you paste or drag in.

*Do @mentions still autocomplete file names?*
They do in both, with one exception: Desktop offers no autocomplete on the first message of a cloud session.

*Can I move my `--print` scripts over?*
No. Scripting and automation, whether with `--print` or the Agent SDK, stay with the CLI and aren't available in Desktop. For jobs that recur, Desktop provides scheduled tasks, while the CLI approach is a cron job or a CI pipeline.